niche-report is a skill in the Keyword Research for Etsy plugin on the Claude marketplace that studies a product niche on Etsy. According to the listing, it covers demand, competition, leading listings and shops, and listing ideas. It works from one of two starting points: a saved MakeBox report or a quick free look. The skill is meant for moments when a seller asks if a niche is worth it.